# Questions and answers: Claude Code output styles by version and app

An output style sets Claude's role, tone, and response format for a Claude Code session. Several ways of working with styles depend on the version or the app.

**Can I change styles from my phone?**
Yes. The `/output-style` command works from the mobile app or the web via Remote Control, where the list and the selection are limited to built-in styles. The command also works in non-interactive mode and in Agent SDK sessions. Claude Code v2.1.269 or later is required.

**Why does `/config` show no style menu in the Desktop app?**
In the Desktop app, `/config` opens **Settings > Code** or **Settings > Claude Code**. Set the style through the `outputStyle` field in a settings file such as `.claude/settings.local.json`, the file that the terminal menu writes:

```json
{
  "outputStyle": "Explanatory"
}
```

**What does the VS Code extension offer?**
From Claude Code v2.1.257, the **Output styles** entry in the `/` command menu lets you pick a style, custom ones included. From v2.1.261, the same menu can create a custom style file for you. That file is Markdown, with frontmatter metadata followed by instructions for Claude, and its file name serves as the style name unless `name` is set.

**Do I need `/clear` after switching?**
On v2.1.251 or later you don't, because Claude picks up the new style with your next message. Before v2.1.251, the change waited until you ran `/clear` or began a new session.

| Version | What it enables |
| :- | :- |
| v2.1.251 | A mid-session switch applies from the next message |
| v2.1.257 | VS Code **Output styles** picker |
| v2.1.261 | Style file creation from the VS Code menu |
| v2.1.269 | `/output-style` in non-interactive mode, Agent SDK sessions, and Remote Control |